A property manager's maintenance agent overwrote its note about a building's boiler schedule yesterday, and the operations lead wants the earlier text back.

In Claude Managed Agents, every write to a memory store creates an immutable memory version with an ID prefixed `memver_…`. Versions can be listed, retrieved or redacted. They are retained for 30 days, and recent versions are always kept, so yesterday's text is still available.

There is no restore endpoint. He lists the versions, retrieves the older one, and writes its `content` back to the memory, which itself creates a new version. If other sessions share the store, he can use optimistic concurrency on that write through a `content_sha256` precondition, which makes the write conditional on a hash of the content.